The Browser Use plugin for Claude is intended, by the account of its own marketplace listing, for use "whenever a task involves a website or web app." The listing then names the kinds of work it has in mind: browsing, scraping and data extraction, filling forms, testing sites, taking screenshots and automating web workflows. The plugin supports this work by giving Claude a real browser.